**The two-certificate cap when repeating MCP tunnel setup**

Two active certificates is the limit to check before provisioning a Claude Platform MCP tunnel (research preview) with an empty `data/` folder or a different `TUNNEL_ID`. Only those two situations produce and register a fresh CA, and if both slots are taken, one certificate has to be revoked in the Claude Console beforehand. An ordinary repeat of `docker compose run --rm setup` picks up the saved tunnel ID and CA from `data/` and adds no extra tunnel. This behavior is the idempotency of `setup init`, the command that the setup service runs under programmatic access.